Two habits of a lab-notebook assistant clash with preserved thinking on Claude Platform: it swaps early turns for its own summary, and it needs new tools partway through a session. Changing what precedes a replayed `thinking` block is an edit, and these shapes traditionally have no append-only version.

Two newer betas supply one. On-demand compaction (`compact-2026-09-04`) has the server write a signed summary, requested with:

```json
"compaction": {"type": "summarize"}
```

Inline tool definitions (`inline-tools-2026-09-15`) let the app define a tool inside a message.

Each beta is documented for specific platforms, and compaction's supported models vary by platform, so the team must check its own deployment. Where a beta is unavailable, the older approaches apply: measure the edit's effect and decide whether to accept it, or freeze the history and replay it unchanged.